One turn in a TypeScript Agent SDK session can span two models. A response that is in progress completes on the model that started it, and from Claude Code's next model call onward the turn runs on the newly chosen one, while subagents are unaffected and stay on theirs. This holds from Claude Code v2.1.212; earlier versions deferred a mid-turn change until the following turn. The change is made by passing `model` to `applyFlagSettings()` in streaming input mode.